**CLAUDE.md setup instructions for the road trip planner**

The `CLAUDE.md` file of the road trip planner quickstart (anthropics/claude-quickstarts) tells Claude what to do when a user asks to set up, run or debug the app. First, Claude invokes `/claude-api`, which loads the Managed Agents API reference covering agents, environments, sessions, events, vaults, credentials and webhooks. That reference is the source of truth for any SDK call, and Claude is told not to guess field names. Next, Claude reads `skill.md` and walks the user through it in order; that file holds the key signups, the provisioning step and the debugging table.